**Q: I remember the Workflow tool in Claude Code having a huge description, close to 6k tokens. Is that still the case?**

No, that figure is out of date. The Workflow tool's description used to be 5.7k tokens, and Claude Code 2.1.248 reduced it to about 1k tokens to shrink the tool's prompt footprint. The material wasn't thrown away. The reference for writing workflow scripts moved out of the tool description and into a skill called `workflow-authoring`, which is bundled with Claude Code. So on 2.1.248 the script-writing guidance lives in that skill, and the tool's own description is the short version.